Maria, a recruiter, worked in a shared hiring project on both Tuesday and Wednesday, but the staffing agency's contribution tracker shows zero for her on Wednesday. The tracker filters Claude Enterprise Analytics API user activity by project and reads only `chat_metrics`.

With a project filter, each day's project activity is counted in exactly one place. If the user sent a chat message that day in Chat and Cowork unified (which brings Cowork's features into claude.ai chat), all of their project activity is in `chat_cowork_unified_metrics.chat`. On other days it is in `chat_metrics`. The tracker must read both locations, and a day's activity will not be duplicated between them. The filter also accepts only the IDs of classic projects, which bundle chats. Passing an ID that starts with `chan_`, the prefix used by the new projects experience, returns a 400 error.